**What's Anthropic's position on putting personal data into Claude?**

*New Claude Free user here. I assumed that since Claude is trained to respect privacy, Anthropic would be happy for me to paste in whatever personal details I like. Is that the stance?*

Anthropic's position points the other way. It encourages its users not to use its products and services to process personal data. That guidance is one of the steps Anthropic takes to minimize the privacy impact of training on individuals, alongside staying off password-protected pages, not bypassing CAPTCHA controls, and doing due diligence on licensed data. It matters on consumer plans (Free, Pro and Max) because data that users provide, and chats or coding sessions they allow Anthropic to use, are among the training sources that may contain personal data.